A company's internal coding agent works through long sessions on a warehouse management system, rereading its growing history on every turn. The developer comparing Claude Opus 5 with Claude Opus 5.5 has a cost sheet with only input and output columns.

The sheet needs a column for cache reads. With prompt caching, the prior prompt in each request is billed as a cache read, at a price that differs by model. Claude Opus 5.5's token prices are lower than Claude Opus 5's, and the drop is largest for cache reads. The frontier tier shows a similar pattern: in Anthropic's upgrade measurements on its SWE-bench Pro coding subset, most of Claude Fable 5.1's saving came from its lower cache-read price.

The developer should split usage into input, output, cache writes and cache reads, price each at the candidate model's rates, and compare cost per solved task.